# Design note: workspace retention during a pause on Kubernetes

This note covers self-hosted Claude Managed Agents on Kubernetes. A session's files live in its `/workspace` volume, named `workspace-<sandbox-name>` on this platform. Pausing an agent stops its work until it is unpaused, but idle time can keep counting during the pause.

**The setting.** `dispatcher.retentionDays` holds the count of days that matters here. Those days restart from zero only if the dispatcher recorded the pause. Two details determine whether it did:

- The dispatcher checks every 5 minutes.
- It records a pause only while `dispatcher.retentionDays` is above `0`.

A pause that went unrecorded leaves the day count running from where it was, so a runbook shouldn't treat every pause as a fresh start.

**Release version.** If the cluster doesn't run the latest release, check whether `dispatcher.retentionDays` can delete files during a pause.

**Coordinators.** A coordinator is an agent whose sessions use another agent as a subagent. Pausing only the subagent doesn't protect the coordinator's `/workspace`, so a coordinator left unpaused needs separate attention.

**Copies.** For files that must be kept, the runbook takes an archive with a tool that leaves symbolic links unfollowed, such as `tar`. The copy counts as complete once it has finished without printing an error and `tar -tf` shows the expected files. The archive is then unpacked into a folder that is empty.